A product manager has written a two-paragraph description of her demo in her own format and is about to open a pull request against Anthropic's anthropics/claude-code-playground repository. A teammate asks which model she used and how she built it, and neither answer is in her write-up.

The last two items of the pre-flight checklist, `_template/PREFLIGHT.md`, apply. The entry's README must follow `_template/README.md`, name the public model used and explain how the entry was built. The private repository's pre-flight scan must also pass locally.

She copies `_template/README.md` into her entry's folder as `README.md`, fills in every section and deletes the comments. Under "How it was built" she covers Model, Prompt(s), Transcript and Iterations, the last of which the template calls the most useful part. Then she runs the pre-flight scan locally and confirms that it passes.